Claude Duet for Mac follows the organization's Claude Duet setting. On Team plans, and on Enterprise plans in the private beta, Claude Duet must be on for the organization before members can use the Mac app. The organization's Mobile app restriction setting doesn't apply to Claude Duet for Mac.